On each retry in the Claude Cookbook evaluator-optimizer recipe (December 2024), the generating LLM call is shown all of its earlier attempts, not just the last one. The feedback it sees comes from the most recent evaluation only. The Python loop takes the attempts from `memory`, its list of generated results, and the comments from `feedback`, joins them with newlines, and stores the combined text in the variable `context`.

```python
context = "\n".join(["Previous attempts:", *[f"- {m}" for m in memory], f"\nFeedback: {feedback}"])
```